**Q: Any quick tricks for a better first draft out of Claude Cowork? I want it to sound like us, and I don't want to check every line equally hard.**

Two practices help. To get your voice, drop an example you like into the working folder, such as a past sprint retro that turned out well. Claude Cowork matches its structure and voice. To focus your review, add this line to the prompt:

```
flag anything you're not confident about
```

The flags tell you where to look first when you go through the draft. The example shapes how the document reads, and the added line sets the order in which you check it.